**Q: Fathom plugin for Claude: which tools does it expose?**

Seven. The Fathom plugin's listing in the Claude marketplace names these tools:

- get_identity
- list_teams
- list_meetings
- get_meeting_summary
- get_meeting_transcript
- find_person
- search_meetings

Four of the seven have "meeting" or "meetings" in the name: list_meetings, search_meetings, get_meeting_summary and get_meeting_transcript. The other three are get_identity, list_teams and find_person. Fathom describes itself in the listing as "Your Meeting Intelligence Layer", a plugin that gives a user access to meeting summaries, transcripts and action items inside Claude conversations.